When error annotations, the job summary and the failed step's log leave a Claude Security scan failure in GitHub Actions unexplained, the next resort is the record of the session. It may contain a credential from the scanned code, which means it should never be printed and should be deleted once used. A private test repository is the only place to collect it or to enable step debug logging. To collect it, add a final step under `if: always()` that uploads `${{ runner.temp }}/claude-execution-output.json` as an artifact.